`assistant_message` is the string that `ConversationManager`, a multi-turn chat class you write with the Anthropic Python SDK, saves as Claude's side of a turn. It contains only the first text block of the reply. `next()` scans `response.content` and stops at the earliest block whose `type` is `"text"`. Its second argument, `""`, makes the value an empty string when the response has no text block.

```python
assistant_message = next(
    (b.text for b in response.content if b.type == "text"), ""
)
self.messages.append({"role": "assistant", "content": assistant_message})
```